# How to route a tool call to `canUseTool` for approval in the Claude Agent SDK

The Claude Agent SDK manages tool use with permission modes, hooks, and declarative allow/deny rules. Modes and rules set what runs automatically, and your `canUseTool` callback handles calls that still need approval. The right way to send a call to that callback depends on the kind of tool.

1. **Add an `ask` rule in settings.json.** Claude Code evaluates ask rules after deny rules and before the permission mode. When one applies, the call falls through to `canUseTool` for confirmation, and `bypassPermissions` mode doesn't prevent that. Confirm that no deny rule matches the same call, since a denied call never reaches the callback.

2. **For an MCP tool that needs user interaction, set the annotation on the server.** Tools whose server sets `_meta["anthropic/requiresUserInteraction"]` go to the callback even when an allow rule matches. The annotation needs Claude Code v2.1.199 or later. `AskUserQuestion` already behaves this way.

3. **For a custom tool in the TypeScript SDK, set `permission_policy` to `always_ask`.** No allow rule approves its calls after that, not even an entry in `allowedTools`.

4. **Check the result against your permission mode.**

| Tool | Mode | Outcome |
| :- | :- | :- |
| `AskUserQuestion` or annotated MCP tool | `dontAsk` | Denied, because the mode turns each prompt into a denial |
| `always_ask` custom tool | `dontAsk` | Denied |
| `always_ask` custom tool | `auto`, `plan`, or `bypassPermissions` | Can be approved before the callback runs |

An `always_ask` tool therefore needs a mode other than those four if its calls must reach your callback.